**`claude plugin test`**

`claude plugin test` is the shell command that runs automated tests for a Claude Code mod. Each test loads the mod, sends events through the mod's hooks as Claude Code would send them, and then checks what those hooks did. Nothing in the run depends on a live session, a sign-in, or a network connection. Running it from the mod's directory lets you find a broken hook while it is still on your machine and has not yet reached a session.

```bash
claude plugin test
```